**`resumption` and `server_timeout_minutes` in the Anthropic PHP SDK**

`resumption` is a beta setting that continues a response that stopped at a limit. To use it, a request sends the `resumption-2026-10-08` beta and enables `resumption`. Its companion, `server_timeout_minutes`, sets how long the server works on a request. The Anthropic PHP SDK added support for resumption and server timeouts together in version 1.25.0, released on 2026-12-22. That release also made `stop_details` a union in the beta types, so its type needs checking before a refusal's fields are read.